**Dropped thinking blocks and the prompt cache**

A dropped thinking block is any thinking block that the Claude API leaves out on a given request. Two example causes are replaying the block to a model unable to read it and a history-editing-check `drop_block`. From the block's position onward the messages cache changes, while the tools and system caches are unaffected. No cache-preserving form exists for this case. Blocks that the receiving model can read, returned without modification, leave the cache intact.